The lost-and-found matcher at a city transit agency pairs rider descriptions with logged items through the Claude API. Asked to make it quicker, a contractor runs the existing setup on the eval and finds that it scores below the quality bar the agency chose.

A measured latency search, which compares many latency changes on an eval, settles this case in advance. The baseline is normally the current setup, and it runs in every pass beside the candidates. When that setup fails the quality bar, the first job becomes finding a configuration, a combination of model, effort and thinking, that clears the bar.

Once found, that configuration takes over as the baseline. The contractor compares every later speed change against it, and the original setup no longer serves as the reference for the rest of the search.